**Saw a duplicate run in our logs: Claude called the provisioning tool a second time after we had delivered the first call's output. Should we design for that?**

Yes, if a second run would cost money or change something. With async tools on the Claude API, you answer a slow custom tool call with `"status": "running"` and send the output afterward as a late result. In rare cases, Claude calls the same tool again and doesn't use that late result.

Make the repeat call safe in your own tool code. For example, if the job is already running, return that job. If it has finished, return its stored result. In both cases, don't start the work again.